**Working Groups versus Interest Groups in MCP: the reason for two types**

Working Groups and Interest Groups are separate types in Model Context Protocol (MCP) governance because groups form for two different motives. SEP-1302, a Final proposal created on 2025-08-05 and preserved as a historical record, observed this in requests to the CWG (Community Working Groups) Discord. Some groups, such as `search-tools`, formed to collaborate on a deliverable, which is the Working Group motive. Others, such as `enterprise`, formed around common interests and a wish for a sub-community without specific deliverables yet, which is the Interest Group motive.